Years ago Elin added a line to her shell profile telling command-line tools not to track her, then forgot about it. Now Claude Code's command for bringing over existing configuration keeps saying it isn't available, even after several sessions.

The command is `claude import`, which Claude Code switches on through a feature flag it fetches from Anthropic. Setting any of these variables turns off feature-flag fetching, so `claude import` stays unavailable:

- `DISABLE_TELEMETRY`
- `DO_NOT_TRACK`
- `CLAUDE_CODE_DISABLE_FEATURE_FLAGS`
- `DISABLE_GROWTHBOOK`
- `CLAUDE_CODE_DISABLE_NONESSENTIAL_TRAFFIC`

Elin finds `DO_NOT_TRACK` in her profile. She wants to keep it, so she does the setup by hand: `claude mcp add` for MCP servers, plus the `CLAUDE.md` files, skills and commands, and subagents she needs.